An independent consultant is asked by clients whether each new AI release is really better than the last. She would like to know how someone who builds these tools judges that for himself.

Boris Cherny, creator of Claude Code at Anthropic, uses a recurring set of challenges. In the Ramp episode of Office Hours with Boris Cherny, he said he has tests that he gives every model when it comes out. No earlier model was ever able to do all of them, he said, and Fable was the first model that "just did all the things."

His account includes a condition: when Fable struggled, he used a dynamic workflow, in which Claude orchestrates a bunch of subagents. He said that you just tell Claude to "use a workflow" and Fable does it.